AI agents, meaning software that interacts with its environment and acts to complete a defined goal, can draw on several kinds of help. An agent can have access to tools, to external services, or even to other AI agents in order to reach its goal. Claude Code, Anthropic's agentic coding tool, works as an AI agent and connects to external tools.